**Q: A user wants a copy of their Claude conversations from Office. Which admin command gets that out?**

Use `/claude-for-msft-365-install:export-data`, part of the claude-for-msft-365-install plugin in Anthropic's anthropics/financial-services repository. It exports a copy of a user's chat history, skills and MCP registrations from the Claude Office add-in. The same command is also where to look for the exact on-disk paths of the add-in's data and for what to check when history looks missing. Handle the result carefully: the export contains sign-in credentials and connector tokens as well as conversation text, and the plugin's README says to treat the output folder as a secret.